# Design note: a sizing and version dashboard for Claude Code self-hosted runners

**Goal.** Show on one screen whether each runner is sized well and up to date. Runners execute Claude Code cloud sessions on our hosts in a self-hosted environment, which is in public beta on Team and Enterprise plans.

**Load row.** Plot `claude_code_self_hosted_runner_active_sessions`, the sessions currently running, against `claude_code_self_hosted_runner_capacity`, the value configured with `--capacity`.

**Memory row.** Plot `claude_code_self_hosted_runner_memory_available_bytes` beside `claude_code_self_hosted_runner_memory_limit_bytes`. The first, on Linux with Claude Code v2.1.347 or later, is an approximation of the memory remaining before the kernel kills processes. The second is the memory limit of the runner's container or machine. Draw a threshold at 10% of the limit, since below it the runner logs `memory is running out`. The remedies are a lower `--capacity` or more memory, which is why this row sits under the load row.

**Version row.** List `claude_code_self_hosted_runner_info{runner_id,version,client_label}` as a table. Its value is always `1`, and the labels give the fleet inventory and reveal version drift. Next to it, chart turns that ended on an API error because of an old version:

```promql
claude_code_self_hosted_runner_turn_api_errors_total{error_kind="claude_code_version_too_old"}
```

This counter requires v2.1.341 or later and also reports kinds such as `tls_untrusted_ca`, `429`, and `5xx`.

**Startup row.** Use the histogram `claude_code_self_hosted_runner_session_init_duration_seconds` for overall init time. Add `claude_code_self_hosted_runner_session_init_step_duration_seconds{step}` (`connect`, `prepare`, `sources`, `branches`, `launch`) and `claude_code_self_hosted_runner_checkout_hook_duration_seconds{result}` (`ok`, `failed`, `timeout`). Those two histograms require v2.1.345 or later, so older runners contribute nothing to them.